**`a deny rule now blocks a command that the watch runs`**

`a deny rule now blocks a command that the watch runs` is a reason in Claude Code's `Stopped watching` line. It tells you that a running watch, Claude's ongoing pull request work after `/ship` or `/steward`, ended because a deny rule covers one of its commands. Before v2.1.331, the line has `forbids` in place of `blocks`. You can see the rule by typing `/permissions` in a terminal session or by looking in your settings files.